After finishing a contract, freelance iOS developer Marta uninstalled the client's VPN software from her Mac. Since then Claude Code has failed to connect, although `curl -I https://api.anthropic.com` still gets through to the Claude API.

On macOS, a VPN client that was disconnected or uninstalled can leave a tunnel interface or a routing rule behind. That is one of the known causes when `curl` succeeds and Claude Code doesn't. Marta can list her network interfaces in a terminal:

```bash
ifconfig
```

In the output she looks for stale `utun` interfaces, the tunnels a VPN client may have left. Then she opens System Settings and removes the VPN's network extension. The same check applies to someone who only disconnected a VPN and never uninstalled it, since either case can leave these remnants.